Phase 1 of the `build-mcp-server` skill, part of Anthropic's mcp-server-dev plugin, is titled "Interrogate the use case" and consists of five questions about the planned Model Context Protocol (MCP) server. The first asks what it connects to, and the second who will use it. The third asks how many distinct actions it exposes. The fourth asks whether a tool needs mid-call user input or rich display, and the fifth asks what auth the upstream service uses.